The tools of an agent in Claude Managed Agents run inside containers, and something has to say how those containers are set up. That configuration is kept in a template which a session references together with its agent ID and initial instructions. Managed Agents names this container-provisioning template the Environment and exposes it at `/v1/environments`.